**Andrew Baker on making Capitec "AI tolerant"**

Andrew Baker, Group CIO at the South African bank Capitec, described the bank's preparation for AI in Anthropic's customer story on Capitec. “We engineered all of Capitec’s backbone to be AI tolerant,” he said. The story reports that Capitec made its backbone safe for AI before it built anything with AI. At present no model can reach a system that writes data, so Claude queries read replicas, and a proxy built by Capitec estimates each query's cost and rejects anything too expensive.